**My Claude agent keeps botching one output format, and I've now explained the format three ways in its instructions. Time for explanation number four?**

Consider showing it instead. In an eval hillclimb, where each round applies a change and re-runs a fixed eval, the change doesn't have to be prose. A worked example, a code snippet or a concrete helper script should be written in place of another paragraph whenever it would guide the model better.

For your format problem, that could be one worked example of correct output, or a small helper script that the agent uses. The `/claude-api hillclimb` workflow treats the form of a proposed change as a free choice unless you object. Make the edit within the agreed scope, run the eval, and read the transcripts to see what it did.